**Q: When the claude-for-manufacturing plugin pulls tolerances out of an RFQ package, how can I tell where each number came from?**

The intake form contract, which defines what the `customer-inquiry-intake` skill emits and the `quote-build` skill consumes, gives every entry in a line item's `specs` list a `reading_basis`. That field says how the value got onto the form, and it takes one of four values:

- `printed_callout`: the value is printed against the feature on the drawing.
- `general_note`: the drawing's general tolerance note was applied to this feature.
- `from_text`: the value is stated in the RFQ (request for quote) text or a written spec, not on a drawing.
- `unreadable_flagged`: the value is present but not legible.

Each spec entry also carries a `source_ref`, so an estimator can check the reading against the customer's package.